**How should my error handling catch a safety refusal under a schema?**

*Our retry layer only watches HTTP status codes. Will it notice when Claude declines a structured outputs request on safety grounds?*

It won't, because a refusal arrives with a 200 status code. The signal is in the body: `stop_reason: "refusal"`. Claude keeps its safety and helpfulness properties when you use structured outputs, and the refusal message takes precedence over schema constraints, so the output might not match your schema. You're also billed for the tokens that were generated.

Add a check on the stop reason before any parsing. In the Python SDK, with `response` returned by `client.messages.create`:

```python
if response.stop_reason == "refusal":
    print(f"No usable output: {response.stop_reason}")
```

JSON output should be parsed only when the stop reason is `end_turn`.